**Searching for a second safety report that isn't separate**

A team that makes a network-monitoring dashboard keeps an internal wiki with one row per AI model and a link to Anthropic's safety write-up for each. The row for Claude Fable 5 is filled in. The row for Claude Mythos 5 has stayed empty for days, since nobody can find a write-up devoted to it.

Both rows should hold the same link. Anthropic published a single system card, its report on safety evaluations and deployment decisions, for Claude Fable 5 and Claude Mythos 5 together: https://www.anthropic.com/claude-fable-5-mythos-5-system-card.

The shared card does not mean shared access. Claude Mythos 5 has Claude Fable 5's specifications and pricing, but it is offered separately for defensive cybersecurity workflows, and only to organizations verified through Anthropic's verification programs, such as the Cyber Verification Program. The wiki's Mythos row should record that restriction beside the link.